# House rules for a shared Claude request builder

Our services build Messages API requests through one internal module. These rules apply to its thinking-off mode, in which `thinking.type` is `"disabled"` or `"between_tools"` and Claude does no up-front reasoning.

**Rule 1: strip `block_binding` in thinking-off mode.**
Reason: `block_binding` is a field of preserved thinking, and the API returns a 400 error when a request sends it with thinking off. The builder removes it before the request leaves.

**Rule 2: fix effort when the conversation is created.**
Reason: several Claude models turn off thinking only at `high` effort or lower, including Claude Opus 5, Claude Haiku 5.5 and Claude Sonnet 5.5. On models with this limit, effort can't change partway through a conversation. Maintainers check "Thinking types by model" on the Thinking configuration page when they add a model.

**Rule 3: count kept thinking blocks in cost estimates.**
Reason: if a conversation switches `thinking.type`, the thinking blocks kept from its earlier turns continue to be billed as input. An estimate that drops them at the switch comes out too low.

**Rule 4: never attach the thinking titles beta header by default.**
Reason: turning off thinking on `/v1/messages` is HIPAA eligible, and it is eligible for zero data retention with restrictions on Covered Models. Thinking titles are not HIPAA eligible. The API returns a 400 error to a HIPAA-enabled organization that sends `thinking-display-titles-2026-12-01`, so callers opt in to the header themselves.

A change to the module cites the rule that it touches and adds a test for it.